**`cleanupPeriodDays` and Code retention in Claude Desktop on 3P**

`cleanupPeriodDays` is a Claude Code setting that can delete Code conversations earlier than Claude Desktop on 3P's `codeSessionRetentionDays`, the key that sets how many idle days a Code session lasts. This can happen when `cleanupPeriodDays` appears in Claude Code's managed settings, or when a user's own settings give it a value under 2. It can delete conversations even if `codeSessionRetentionDays` has never been set.